**Making Claude pause for a pending result**

An application that wants the next response to be a wait call, because a slow job was answered with `status: "running"`, can require it. Async tools on the Claude Messages API count the wait tool among the request's tools, so forced tool use covers it, provided that the model and the thinking setting permit forcing. Requiring some tool without saying which leaves waiting as one possible pick: that's a `tool_choice` of `any`. Naming the wait tool takes a `tool_choice` of `tool`.